### `Grep` tool: pattern, scope and mode inputs (Python Agent SDK)

`Grep` is the regular-expression search tool in the Python Agent SDK. Its one required input is `pattern`, the regular expression. Three optional inputs set the scope: `path` is the file or directory to search in, `glob` is a glob pattern that filters files, and `type` is the file type to search. `output_mode` accepts `"content"`, `"files_with_matches"` or `"count"`, and the bool `multiline` enables multiline mode.

```python
# Excerpt of the Grep input
{
    "pattern": str,
    "path": str | None,
    "glob": str | None,
    "type": str | None,
    "output_mode": str | None,
    "multiline": bool | None,
}
```